Creating yet another login is a step that new users can skip when a service accepts their Claude account, which reduces drop-off during sign-up. A person who joined a design tool through its connector in Claude can later use the same account on the tool's website or app. Developers get both effects by adding signing in with Claude, a beta Claude Platform feature.